**Q: What are the steps to bring up the containerized OpenShell gateway in the openshell-policy quickstart, and how do I know it worked?**

The openshell-policy quickstart in Anthropic's claude-quickstarts repository gives five commands in this order:

```sh
make dev
make ops-image
make pki
make gateway-up
scripts/ops openshell status
```

`make dev` runs on the machine itself. It creates the .venv used by `make apply`, and the gRPC client, which the container shares. `make ops-image` builds the ops container, where the NVIDIA OpenShell CLI and other tools run. `make pki` creates the gateway's certificates and JWT key, and `make gateway-up` starts the gateway. The last command is the check: it runs `openshell status` inside the ops container and should report "Connected" and "Authenticated (mTLS transport)".